`NODE_EXTRA_CA_CERTS`, the mTLS client certificate variables and other proxy and TLS variables have no effect when they're set in the `env` block of a repo's `.claude/settings.json` and the Claude Code cloud session runs in an Anthropic-hosted environment. Claude Code ignores these keys there. The hosting environment manages the session's API connection, which is why the repository's values aren't used.